An operations manager at a regional bike-share company keeps a list of chores that come back on a fixed rhythm. Trip data has to be copied between two systems every night, and the staff want a short summary each morning. She asks her developer which of these an agent could handle on a timetable.

Both match the uses that Anthropic suggests for scheduled deployments in Claude Managed Agents, which it announced in public beta on June 9, 2026. Anthropic names recurring work and gives three examples: a nightly data sync, a weekly compliance scan, and a daily digest.

The fit comes from how the feature runs. A scheduled deployment fires on a cron schedule, a repeating timetable, and each firing starts a new agent session that completes its task. Her data copy is the nightly sync, and her morning summary is the daily digest.